Switching from the browser to another client does not get a user around an agency's tenant allowlist in Claude for Government, provided the traffic still passes through the agency's proxy. Claude Code, the desktop application, the Claude for Microsoft 365 add-ins and direct API calls are all checked, as is the web application with its tenant and organization admin portals. The same goes for the Analytics API, the Compliance API and SCIM directory provisioning. All of these paths fall under tenant restrictions, driven by the `Anthropic-Allowed-Tenant-Ids` header.